**My TeammateIdle hook script for Claude Code keys off `team_name`. Fine to keep doing that?**

Plan to move off it. `team_name` is a session-derived team name, such as `session-a1b2c3d4`, and it is deprecated and will be removed in a future release. The `TeammateIdle` event, which runs when an agent team teammate is about to go idle after its turn, still passes it for now. The other event-specific field is `teammate_name`, the name of the teammate going idle. Both arrive alongside the common input fields:

```json
{
  "hook_event_name": "TeammateIdle",
  "teammate_name": "researcher",
  "team_name": "session-a1b2c3d4"
}
```

If your script only needs to know which teammate finished, `teammate_name` provides that.